**The note worked, but two problems remain**

Users of a study-guide generator often bundle requests: an outline, a quiz and a detailed explanation. When a safety classifier stops Claude Opus 5.6 (`stop_reason: "refusal"`), the app sends a `user` message note saying that a classifier stopped the response, that the content must not be produced again, and that the stop should be assumed right. Since then, the quiz sometimes never arrives, and some chats are refused repeatedly.

Both effects are expected. In Anthropic's testing, the note made Claude Opus 5.6 argue with refusals less often, and it also made the model more likely to leave other parts of the stopped request unfinished. Check which parts were delivered.

The note doesn't prevent further refusals either. As long as the conversation keeps the refused request, it can be refused again, and that holds until the app resets the conversation's context.